Claude Platform OAuth, while in beta, is prerelease software that Anthropic classifies as a Beta Service. Two sets of terms cover its use: the agreement that you already have with Anthropic (the Commercial Terms of Service are one example) and the Service Specific Terms. For engineers, the classification means that endpoints, parameters and behavior aren't fixed and can change before the beta ends. It also comes with a caution that the service might not be suitable for production use.